A chemist whose idea got a check mark on the first screen tells her lab that it has been confirmed as new. That reads too much into the result. In the ip-legal invention-intake skill from Anthropic's claude-for-legal repository, Screen 1 is called novelty signals, and it looks only at the disclosure's own description for self-evident novelty problems. It is not a full novelty analysis. That requires a prior-art search, which is a separate step that the skill does not perform. A clear mark therefore means that her write-up showed no evident problem on its face. When a description is ambiguous, the skill tells Claude to mark it 🟡, flagged for a further look, and leave the prior-art search to settle it.